Last month Owen, a high school teacher, drafted a chemistry unit plan with Claude. Now he wants help finding a colleague to review it, so in a new conversation he says the plan came from an earlier chat. Claude can't search his past chats to find it.

He has two ways forward. He can turn on the setting named "Search and reference chats" in his Claude settings so that Claude can look for the earlier work. Or he can paste the unit plan into the current conversation instead.

Claude Academy's "phone a friend" prompt, which has Claude suggest reviewers from a person's email, builds in both routes: "If I say it came from an earlier chat with you, search my past chats for it; if you can't, tell me how to turn on "Search and reference chats" in my settings, or ask me to paste it instead."